A fictional engineering consultancy named Meridian built and ran an eval, meaning a test on its own cases that produces a number to decide from, for a single prompt. Learners see how it did so in each of four main lessons, always after a short video. This video-then-example format belongs to "Introduction to Evals," a course on Claude Academy. Meridian is not a real company.